An engineer building a chart generator for a sports blog wants the agent's sandbox on a restricted network. The trouble is that the plotting scripts depend on public libraries that have to be downloaded before they can run.

Claude Managed Agents (beta) covers this case in the environment, the configuration that defines the sandbox where an agent runs. Under `limited` networking, setting `allow_package_managers` to true lets code in the sandbox reach public package registries and code hosts. The Python SDK call is:

```python
from anthropic import Anthropic

client = Anthropic()

environment = client.beta.environments.create(
    name="charts-env",
    config={
        "type": "cloud",
        "networking": {"type": "limited", "allow_package_managers": True},
    },
)
```

The flag sits inside the `networking` object beside `"type": "limited"`. It does not make the web search or web fetch tools return results: in an environment like this one, with no `allowed_hosts` listed, they come back empty.